Priya maintains a small internal tool and is tired of typing "keep going" every time her coding assistant stops partway through a job. She has heard there is an Anthropic plugin that makes Claude Code work on a task over and over on its own, and she wants to know what it is called and where it lives.

It is the Ralph Loop plugin, kept at `plugins/ralph-loop` in Anthropic's `claude-plugins-official` GitHub repository. The `/plugins` folder of that repository holds plugins developed and maintained by Anthropic. Ralph Loop is an implementation of the Ralph Wiggum technique for iterative, self-referential AI development loops in Claude Code. "Iterative" means the work goes round in repeated passes, and "self-referential" means each pass builds on the files that earlier passes left behind. Priya starts such a loop with the plugin's `/ralph-loop` command.